One engineer is writing find-and-replace instructions for a hotel group whose booking, housekeeping, and loyalty systems were each built in a different language. All of them are leaving Claude Models on Google Cloud (Anthropic managed) for Claude Models on Google Cloud (Google managed).

The instructions should open with installation: each team first installs the SDK package that provides the Google managed client. After that, the import and client creation change as follows:

| Language | Anthropic managed | Google managed |
| --- | --- | --- |
| C# | `AnthropicGoogleCloudClient` | `AnthropicVertexClient` |
| Go | `googlecloud.NewClient()` | `vertex.WithGoogleAuth()` |
| Java | `GoogleCloudBackend` | `VertexBackend` |
| PHP | `Anthropic\GoogleCloud\Client` | `Anthropic\Vertex\Client` |
| Ruby | `Anthropic::GoogleCloudClient` | `Anthropic::VertexClient` |
| Rust | `google_cloud::Client` | `vertex::Client` |

Each team should also check its model IDs and confirm that no feature it uses is unsupported on the Google managed offering.